Nadia built the test servers from the MCP Inspector repository and started a second one while the first was still running. She typed the port from the config file into the Inspector and reached the wrong server.

The composable test servers are config-driven servers for reproducing legacy and modern MCP behavior locally. One is started from the repo root, with `<name>` replaced by a config name such as `logging-modern-http`:

```bash
node test-servers/build/server-composable.js --config test-servers/configs/<name>.json
```

The server prints its URL on stderr. When the port in the config is already in use, it binds the next free port, which is what happened to Nadia. She should copy the printed URL instead of assuming the port, and add that URL as a server in the Inspector. She also sets the Protocol Era to match the config, for example `modern` (the 2026-07-28 revision) for `logging-modern-http.json`.